# Questions and answers: why Claude Sonnet 5.5 may distrust a real user message

**The model said a tool result contained text pretending to be the user. What happened?**
Claude Sonnet 5.5 is trained against indirect prompt injection: hostile instructions that reach it through tool results and other content read during a task. Occasionally it applies that suspicion to something the user really typed. It may then skip the message or ask the user to confirm it.

**Which placements on the Claude API lead to this?**
A message typed mid-task can be misread when it sits inside a `tool_result` block, or when it arrives as a mid-conversation system message directly after a tool result.

**What do the triggers have in common?**
Each puts text immediately after tool results. One is a token countdown that the harness (the code running the tool loop) adds after every result. Another is harness instructions or context inserted on each step. A third is allowing users to send messages during a multistep turn. Countdowns and per-step instructions can recur on every tool call.

**Is an occasional reminder from the harness a problem?**
A one-turn reminder appears far less often than per-step text. If Claude Sonnet 5.5 still reacts to yours in this way, send it less frequently.

**Can the harness tell the model how much budget remains?**
Avoid adding your own token or budget countdown after tool results in interactive sessions where users can type mid-turn.

**Do task budgets carry the same risk?**
Task budgets are in beta and add a similar countdown, yet they haven't been observed to cause the misread. If you do see it while a task budget is active, try running the session without one.